# Code review: billing a linked customer with the Python SDK

The change under review uses Linked billing, part of the Claude Platform OAuth beta, to charge a Claude API request to a customer's Claude organization. The client runs as the app's operator service account.

```python
import anthropic

client = anthropic.Anthropic()

message = client.beta.messages.create(
    model="claude-opus-5-6",
    max_tokens=1024,
    messages=[{"role": "user", "content": "Hello, Claude"}],
    betas=["user-profiles-billing-2026-10-01"],
    user_profile_id="uprof_01HV9Z",
    billing_policy={"type": "billing_policy", "bill_to": "user_profile"},
)
```

**The billing fields are correct.** The call sends the `user-profiles-billing-2026-10-01` beta header through `betas` and sets `bill_to` to `"user_profile"`. The Python SDK turns `user_profile_id` into the `anthropic-user-profile-id` header.

**The hard-coded profile ID needs to go.** The value must be the profile that holds this customer's connection. If `uprof_01HV9Z` belongs to some other linked customer, Anthropic charges that organization and returns no error. Read the ID from the customer's record and check it on each call. Test runs have a cost too: the test customer, a second organization of your own, is charged real money.

**The first call after linking needs a retry.** A connection may need about 10 seconds after the code exchange before it works. If the first request comes back with `user_profile_billing_not_authorized` inside that window, resend it once the 10 seconds are over.

**Spend refusals need handling.** Expect `linked_organization_spend_limit_reached` in three situations: the customer's spend through your app has hit their cap, their organization has hit its own monthly spend limit, or no credit on their account can pay. On `/v1/messages`, read the code from `error.details.error_code`.